The iOS Reference Map of the Zoom plugin, a partner-built Claude plugin in the anthropics/knowledge-work-plugins GitHub repository, has a short list titled "Drift Signals to Watch" for the Zoom Meeting SDK for iOS. It names two signals. One is new AI Companion and smart summary handlers, and the other is category-level method movement between releases.